# Worked example: archiving an MCP tunnel certificate with curl

An operator maintains an existing integration with the Claude Admin API and wants Anthropic to stop trusting one certificate of an MCP (Model Context Protocol) tunnel. The call goes to the beta Archive Tunnel Certificate endpoint. That endpoint is deprecated and superseded by `/v1/tunnels` on the Claude API; existing integrations can use it with the `mcp-tunnels-2026-05-19` beta header and the `org:manage_tunnels` scope during the migration window only.

**Step 1: set the two IDs.** `$TUNNEL_ID` fills the string path parameter `tunnel_id`, the ID of the Tunnel. `$CERTIFICATE_ID` fills the string path parameter `certificate_id`, the ID of the Tunnel Certificate.

**Step 2: send the POST with an empty body.**

```bash
curl https://api.anthropic.com/v1/organizations/tunnels/$TUNNEL_ID/certificates/$CERTIFICATE_ID/archive \
    -X POST \
    -H 'Content-Length: 0' \
    -H 'anthropic-version: 2026-10-21' \
    -H 'anthropic-beta: mcp-tunnels-2026-05-19' \
    -H "Authorization: Bearer $ANTHROPIC_API_KEY"
```

Of these headers, `anthropic-version` is optional, and `anthropic-beta` names the beta.

**Step 3: read the result.** The endpoint returns a `BetaOrganizationTunnelCertificate` object. An example 200 response looks like this:

```json
{
  "id": "tcrt_01JmWq4ZxnBvR7tKpY2sLdH9",
  "archived_at": "2024-11-01T23:59:27.427722Z",
  "created_at": "2024-10-30T23:58:27.427722Z",
  "expires_at": "2024-10-30T23:58:27.427722Z",
  "fingerprint": "9f86d081884c7d659a2feaa0c55ad015a3bf4f1b2b0b822cd15d6c15b0f00a08",
  "tunnel_id": "tnl_01Hx9Kp2RtQvMn3sWbYdLcF8",
  "type": "tunnel_certificate"
}
```

The certificate has now left the set that Anthropic trusts for this tunnel. Its record was not deleted: archiving retains it. The response shows the certificate's `id`, its `tunnel_id`, its `fingerprint` and three timestamps, `archived_at`, `created_at` and `expires_at`. Had this been the tunnel's last non-archived certificate, the call would still have been permitted, and the tunnel would reject MCP traffic until a new certificate was added.